**Should fetched web pages go into a system message?**

*My agent pulls web pages and documents mid-session. I figured I'd inject them as `role: "system"` messages in the Claude Messages API so they get more attention. Any downside?*

There is a serious one. On every model that supports mid-conversation system messages, such as Claude Opus 5.6 or Claude Haiku 5.5, system content is treated as operator instructions and followed. Putting text from outside the conversation there, whether raw tool output, retrieved documents, or web content, hands that text operator-level authority. A fetched page containing instructions would then speak with your voice. Return outside data in `tool_result` blocks instead, reserve system messages for instructions you write, and keep applying the usual mitigations against jailbreaks and prompt injection.